The server behind a museum's audio-guide scripting agent refuses a setting that a developer copied straight from Anthropic's documentation for self-hosted Claude Managed Agents. He retypes the key, compares it letter by letter, and gets the same rejection. His next idea is to guess at alternative spellings.

Guessing isn't the fix. When a self-hosted Claude Managed Agents server rejects a setting that the self-hosted documentation shows, the remedy is to upgrade the server.

For checking how keys are written, the release archive carries a reference of its own. At the top of the archive is `cma-server.example.yaml`, an example file that annotates the common setting keys. It covers the common keys, so it isn't a full list of settings. The developer can read it beside his own settings file, then upgrade the server and apply the setting again.